**Comparison: Three Data-Dependent Skills in Threads Insights - Automations.app**

Within Threads Insights - Automations.app, a Claude marketplace plugin of Threads analytics skills, three skills are described with explicit reference to what data is present. The table sets them side by side as the plugin's listing presents them.

| Skill | What it does | Condition or limit |
|---|---|---|
| `threads-api-readiness` | Prepares or troubleshoots Threads API analytics access | Concerns authorized access |
| `threads-audience-demographics` | Interprets audience locations or demographic breakdowns | Works with available aggregate data, without exposing individual data |
| `threads-discovery-sources` | Explains where users discovered Threads content | Applies when native Insights shows a source breakdown |

The demographics and discovery skills both interpret breakdowns, but they answer different questions. One describes the audience, by location or demographic group, at the aggregate level, meaning figures for groups of people with no individual's data exposed. The other describes where content was found, and it depends on native Insights, the analytics view in Threads itself, displaying a breakdown by source.

The readiness skill differs from both because its subject is access. Besides preparing or troubleshooting authorized Threads API analytics access, it tells permission issues apart from data that is simply empty or unavailable. A team facing missing analytics from the Threads API would use `threads-api-readiness` to work out which of those situations it is in.